GitHub Issues is where the Model Context Protocol (MCP) project keeps actionable items, under the communication guidelines in SEP-994 (created 2025-07-17). The listed uses are bug reports that include reproducible steps, documentation improvements, CI/CD and infrastructure issues, and release tasks together with milestone tracking.